**Will these secrets fit in one store?**

An agent on Claude Managed Agents (beta) might need credentials for 12 MCP servers plus 10 API keys stored as environment-variable credentials. That comes to 22 credentials, two more than a single credential store can take. With 12 and 8, the total of 20 fits exactly. No credential type is exempt from the cap. The store in question is the vault, and its limit is a maximum of 20 credentials.